`low` effort on Claude Haiku 5.5 handles requests that are simple and arrive in high volume, and classifying support tickets is one such workload. In the Claude API's Python SDK, the effort level is passed inside `output_config`:

```python
import anthropic

client = anthropic.Anthropic()
classification_prompt = "Classify this ticket's intent: <request>I need a refund.</request>"

message = client.messages.create(
    model="claude-haiku-5-5",
    max_tokens=2048,
    output_config={"effort": "low"},
    messages=[{"role": "user", "content": classification_prompt}],
)
```

Anthropic's ticket routing example uses this same model and effort level for its classification call.